A freelance developer, Sam, has finished a client project and wants to put its Claude Managed Agents agent away from the terminal. He has an editor open on an empty JSON file and is unsure what payload to write in it.

No payload is needed. The beta Archive Agent endpoint of the Claude API takes a POST without a request body, and the agent is identified by its ID in the URL. The example command sets `Content-Length: 0`, names the API version and the Managed Agents beta, and passes the API key as a bearer token:

```bash
curl https://api.anthropic.com/v1/agents/$AGENT_ID/archive \
    -X POST \
    -H 'Content-Length: 0' \
    -H 'anthropic-version: 2026-10-21' \
    -H 'anthropic-beta: managed-agents-2026-04-01' \
    -H "Authorization: Bearer $ANTHROPIC_API_KEY"
```

Sam sets `AGENT_ID` and `ANTHROPIC_API_KEY` in his shell and runs the command.